If Anthropic refuses the certificate that your tunnel proxy presents, the evidence shows up in the proxy's own logs. This applies to MCP tunnels on Claude Platform, which are in research preview, and concerns inner TLS, the TLS layer that runs from Anthropic to the proxy. Search the proxy output for the message `tls handshake failed`. Finding it directs you to the certificate: its expiry, its Subject Alternative Name, and the registration of its signing CA.